Reproducibility is at risk when the Claude app feature being evaluated looks things up in a search index or database, or draws on a customer's private documents, because that state is live and external to the app. The eval builder should spot this dependency early and find out what can stand in for it, as the answer shapes the later design decisions. What the eval needs in order to be repeatable is a set of fixtures or a test instance.